**What it costs to re-read a star catalogue**

An astronomy club's observing planner attaches the same long object catalogue to each request. Its developer is weighing several Claude models and wants to know what the repeated material costs once it is stored.

With prompt caching on the Claude API, repeated input is billed as a cache read, and that price varies by model, never exceeding a tenth of the input price:

- Claude Haiku 5.5: 0.1x
- Claude Opus 5.5 and Claude Sonnet 5.5: 0.05x
- Claude Fable 5.1 and Claude Fable 5.2: 0.025x

The figure matters when members step outside to the telescope. A keep-alive request, an extra request that refreshes the default 5-minute cache, costs little more than one read. On Opus 5.5, Sonnet 5.5, Fable 5.1 and Fable 5.2, keeping that cache warm can cost less than buying the 1-hour duration, depending on how often and how long members pause.